Since her company switched on automatic checks for uploads, Hana, a team lead in customer support, has been thinking of retiring her list of approved plugin authors and letting agents install whatever they find on forums.

She should keep the list. Skill and plugin scanning, on Enterprise plans in Claude, Claude Cowork, and Enterprise plugin marketplaces, searches for just one threat: third-party skills and plugins built to misuse the access they receive. Passing the scan is no full guarantee of safety, and non-malicious but unintended behavior goes undetected. For those reasons, people should pick additions carefully and install skills and plugins only from sources they trust.

The same rule covers other outcomes. An item with a warn result should be reviewed carefully and used only if its source is trusted. MCP servers aren't scanned, and organizations using customer-managed encryption keys, zero data retention, or HIPAA configurations have no scanning.